**Q: My bulk removal loop branches on `error_code`, but a few Claude Tag `400` responses don't have one. How should it handle those?**

Two cases in the Claude Tag API (beta, Claude Enterprise organizations only) produce a `400` with no `error_code` on channel removal, and in both the request removes nothing.

The first is a Slack group direct message. Skip it. No field marks a channel as one, but the rejection's error message does.

The second is a channel with certain settings that an organization owner manages in claude.ai, such as a restricted runner pool. Ask an organization owner to remove that channel in claude.ai.

Turning Claude off won't help with either case. Both apply to every organization, whether Claude is on or off in the channel.